# Design note: the boundaries of Claude's Google Drive connector

Four boundaries determine what Claude can touch through the Google Drive connector, and each is set in a different place.

**The account.** Google builds and runs the connector. Every user signs in with their own Google account, and the files that account can open are the only ones Claude can reach.

**Google's limits on changes.** Within that set of files, Claude can search and read, and it can make changes such as creating, sharing, moving, or trashing a file. Google narrows the changes, however. For a file that Claude didn't create, renaming, sharing, moving, or trashing may not be possible, and the user makes those changes in Google Drive directly.

**Approval settings.** Whether Claude asks before a change depends on settings in Claude. In some of them, such as the **Auto** permission mode, Claude can create a file with no prompt, and it can share, move, or trash files it created with no prompt either. Suppose a user asks Claude to create a Drive file holding a summary and later asks to share it. In **Auto**, both actions can happen without an approval request. A user who wants to approve each change should check the approval settings before starting; where the message box has a permission mode setting, **Manual** (which can also read **Manually approve**) is the choice to select.

**The kind of data.** This connector deals with files. Searching email is the job of the Gmail connector, and searching a calendar is the job of the Google Calendar connector. Both are separate from Google Drive.